**Is there a TTL on sessions in self-hosted Claude Managed Agents, or is removing them my job?**

Removing them is your job. Age never causes the server to delete a session, and archiving one makes no difference. A session and its history sit in your database until you delete the session through the API.

Two details matter when you do. First, the server can refuse the delete while the session is running, so your code shouldn't assume that every delete request succeeds. Second, a successful delete removes the session and its history from the database, but the server keeps the session's ID. The delete also doesn't reach copies held elsewhere, such as database backups.